**"Standing consent": is that an account permission I have to enable somewhere?**

*New to agents on Claude Platform, and the term sounds official.*

It's text that you write. In the orchestration mode pattern, standing consent is a passage in the description of the orchestration tool, which Anthropic's example names Workflow. The passage states that while orchestration mode is on, the model should author and run a workflow for every substantive task without asking first. A workflow here means splitting a large task into independent subtasks that run as parallel agents.

The consent is conditional on the mode. A mid-conversation system message, on a model and platform that support those, tells the model that the mode is active. After the mode is switched off, the tool reverts to per-request opt-in.